**`drawn()` and `unmount()` on the `$.ui.mount` handle**

`drawn()` and `unmount()` are methods on the handle that `$.ui.mount` returns in a Claude Code mod test, after the mod's `ui.render` hook draws a render site. `drawn()` returns the whole element tree as it was last drawn. `unmount()` removes the drawing. Neither takes an argument. In this TypeScript, `ui` is the handle.

```typescript
const tree = await ui.drawn()
await ui.unmount()
```